SDK versions decide whether user profile calls succeed on Claude Models on Google Cloud (Anthropic managed). These older clients send the calls to the workspace URL and fail:

- Python before 2.3.0
- Java before 3.3.0
- PHP before 1.3.0
- TypeScript `@anthropic-ai/google-cloud-sdk` before 1.1.1
- C# `Anthropic.GoogleCloud` before 1.0.1

The latest SDK client works, and so does calling the organization-level base URL. Create, retrieve, list and update are supported; the docs don't list delete for this platform.